By default, the Anthropic C# SDK reports a badly typed Claude API response only when the property is accessed. Developers who prefer an upfront check have three ways to get one. They can enable it for the whole client:

```csharp
AnthropicClient client = new() { ResponseValidation = true };
```

They can enable it for one request, with `parameters` as the `MessageCreateParams`:

```csharp
var message = await client
    .WithOptions(options => options with { ResponseValidation = true })
    .Messages.Create(parameters);
```

Or they can check a message after it arrives:

```csharp
message.Validate();
```

The first two use the `ResponseValidation` option, and the third calls the `Validate` method.